# Forum thread: "I set tool_choice to none, so why is the overhead still there?"

**Question.** Our Claude API chatbot runs on Claude Sonnet 4.6 and sends the same tool definitions on every turn. For small talk we switch `tool_choice` to `none`. I expected those turns to lose the tool overhead, but my forecast comes out too low.

**Accepted answer.** The overhead you mean includes the tool use system prompt, which the API adds by itself when a request uses `tools`. Its size is listed in two columns: one shared by `auto` and `none`, and one shared by `any` and `tool`. As long as at least one tool is in the request, `none` costs the same system prompt tokens as `auto`. The only case documented as 0 additional tokens is `none` combined with no `tools` at all.

For Claude Sonnet 4.6, your small-talk turns therefore carry 497 tokens. Turns set to `any` or `tool` carry 589. Claude Opus 4.6 has that identical pair, so moving between those two models leaves the number unchanged.

**Follow-up.** We also route some traffic to Claude Haiku 4.5. Same figures?

**Reply.** One token fewer in each column: 496 for `auto` or `none` and 588 for `any` or `tool`. Claude Opus 4.5 and Claude Sonnet 4.5 share those values with Claude Haiku 4.5, though Claude Sonnet 4.5 is retired everywhere except Amazon Bedrock (bedrock-runtime).

To check your forecast against real traffic, read the `usage` metrics. Tool use responses report input and output token counts there like any other Claude API response, so you can compare a `none` turn that includes tools with a `none` turn that omits them.